`/ux-copy` writes or reviews UX copy as part of Anthropic's Design plugin in `anthropics/knowledge-work-plugins`. It handles microcopy, error messages, empty states and onboarding flows. The user can state the need right after the command:

```
/ux-copy error messages for payment flow
```

The response is context-appropriate copy accompanied by tone guidance, alternatives and localization notes. On its own, the command works from the user's description of the context, and a connected knowledge base adds brand voice guidelines.